Anyone looking for endpoints that manage agents, sessions, session events, session threads, memory stores, memories or memory versions under paths that start with `/anthropic/v1/` will find them in the beta Bedrock API reference of the Claude Platform docs. Events and threads are nested beneath a session's path, while memories and memory versions are nested beneath a memory store's path, as in these two examples:

```
GET /anthropic/v1/sessions/{session_id}/threads
GET /anthropic/v1/memory_stores/{memory_store_id}/memories
```